A biology revision app ports its quiz solver to `claude-opus-5-6`. The old version wrote the start of Claude's answer and capped output at one token, but this model rejects such a prefill with a 400 error.

The working pattern in the Claude Messages API sends only a `user` message. A system prompt directs the reasoning into Claude's thinking and limits the reply to the letter. In Python:

```python
message = anthropic.Anthropic().messages.create(
    model="claude-opus-5-6",
    max_tokens=1024,
    system="Answer with only the letter of the correct option. Work it out in your thinking first. The reply is plain text with no Markdown and holds nothing but the answer.",
    messages=[
        {
            "role": "user",
            "content": "What is Latin for ant? (A) Apoidea, (B) Rhopalocera, (C) Formicidae",
        }
    ],
)
```

The limit is `1024` instead of `1` because thinking tokens count toward `max_tokens`. That field is `maxTokens` in Java and PHP, and `MaxTokens` in C# and Go.